# Where `budget_tokens` still belongs

Extended thinking is the Claude API mode in which a request sends `thinking: {"type": "enabled", "budget_tokens": N}`. Adaptive thinking is requested with `thinking: {"type": "adaptive"}` and steered through `output_config.effort`. A codebase that has called Claude for several model generations often contains both, and a cleanup has to decide which `budget_tokens` lines to keep.

**Keep them for Claude 4.5 and earlier.** These models support only extended thinking. Converting their requests to adaptive produces a 400 `invalid_request_error` that reads `adaptive thinking is not supported on this model`.

**Remove them for Claude 4.7 and later.** Extended thinking is not supported there, and `"enabled"` draws a 400 stating that `"thinking.type.enabled" is not supported for this model.` The request should look like this instead:

```json
{
  "thinking": {"type": "adaptive"},
  "output_config": {"effort": "high"}
}
```

**Either choice works for Claude Mythos Preview.** Its thinking is always on, and it is alone among always-on models in accepting extended thinking. What it won't take is `"disabled"`, and its refusal spells out both options:

```text
"thinking.type.disabled" is not supported for this model. Thinking defaults to adaptive mode when not specified; use "thinking.type.enabled" with "budget_tokens" for extended thinking.
```

A request to Claude Mythos Preview with no `thinking` field therefore runs in adaptive mode, and one with `"enabled"` and a budget runs with extended thinking. Code written for it in the second style can't be reused on another always-on model without removing the extended thinking configuration.